GitHub access can remain on a Claude Tag Bundle that shows zero entries. A Bundle is what gives Claude repository access in the Slack places where it is attached, and part of that access sits outside its lists. Repositories under a personal account are an example. So when the Claude Tag API, a beta for Claude Enterprise organizations, returns `[]` for both `repositories` (write access) and `read_only_repositories` (read-only access), the Bundle may still hold access of that unlisted kind.